**Choosing who approves a built-in tool call**

A Managed Agents agent's built-in tool calls can be handled three ways. For approval with no user confirmation, use `always_allow`. To make the user confirm before anything executes, use `always_ask`. To leave every individual call to the server's decision, use `auto`. The chosen value is the `type` of the optional `permission_policy` object on that tool's override in `agent_toolset_20260401`'s `configs`. Send it to `POST /v1/agents` in the Claude API, which is in beta and needs `managed-agents-2026-04-01` in `anthropic-beta`.

```json
{
  "type": "agent_toolset_20260401",
  "configs": [
    {"name": "read", "permission_policy": {"type": "always_allow"}},
    {"name": "write", "permission_policy": {"type": "always_ask"}}
  ]
}
```